A radio station's playout software asks Claude to build tomorrow's playlist, but between tool calls the same process has to go off and service the live broadcast queue. The station's engineer also prefers to keep beta components out of on-air systems.

Both points favor a manual agentic loop on the Claude Messages API. The SDK tool runner, which automates calling the API and executing tools, is a beta feature, so using it means taking a beta dependency. It is also built around per-turn hooks: each iteration yields the assistant message and lets you intervene. Control flow such as interleaving unrelated work mid-loop does not fit those hooks.

With a hand-written loop the engineer owns the entire cycle. It continues while `stop_reason` is `tool_use` or `pause_turn` (or `compaction` with `pause_after_compaction` set), runs tools only at `tool_use`, and handles the broadcast queue in between.